# Annotated script: archiving one agent's idle sessions in Claude Managed Agents

A project has wrapped up, and its sessions in Claude Managed Agents (beta) should accept no more events while their history stays available. Archiving does exactly that. This Python SDK script finds the candidates for one agent and archives them.

```python
ids = []
page = client.beta.sessions.list(limit=20, agent_id=agent.id)
while True:
    ids.extend(s.id for s in page.data)
    if page.next_page is None:
        break
    page = client.beta.sessions.list(
        limit=20, agent_id=agent.id, page=page.next_page
    )

for session_id in ids:
    retrieved = client.beta.sessions.retrieve(session_id)
    if retrieved.status == "idle":
        client.beta.sessions.archive(session_id)
```

**The listing loop.** `limit=20` sets the page size, `.data` holds that page's sessions, and `next_page` is the cursor passed back as `page`. It is `None` (`null` in JSON) when nothing remains. Passing `prev_page` as `page` would step backward, and that cursor is `None` on the first page. Because this loop only advances, iterating directly over the page object would also work.

**The status check.** `retrieve` fetches the session, and `retrieved.status` tells you its current state. The script skips `running` sessions because they cannot be archived. To include one, send a `user.interrupt` event on its own and wait for `idle`.

**What the script misses.** An `idle` session may still have a workflow run open. Archiving it might then return a 400 error, or it might succeed and end that run. For agents that use workflow runs, first send a `user.message` asking the agent to stop its runs, or wait until each has ended, and archive when the session is `idle`.